**`metrics` in `_state.json`: adding a metric mid-loop**

The `metrics` entry in `_state.json` is where an eval hill-climb (the `/claude-api hillclimb` loop of changing a Claude-powered app and rerunning a fixed eval) declares its metrics. It needs updating when a new metric, computed in a scratch script partway through, changes which variant would be picked. The recommendation waits for four steps:

1. Add the metric to the eval runner's grader so every row carries it.
2. Declare it under `metrics` in `_state.json`.
3. Re-grade the existing variants in place, making the comparison apples-to-apples.
4. Rebuild the report and the status table.